**Must Claude wait for a long-running custom tool?**

*Q:* As far as I know, tool use on the Claude API is blocking: Claude calls my report-building tool and nothing happens until I send back the finished result. Is there any way around that?

*A:* Async tools are the way around it. With them, your application answers a slow custom tool's call right away instead of holding the reply until the work is done, and Claude keeps working while the tool runs. The tool takes as long as it did before, but its running time now overlaps with Claude's work. Async tools sit alongside the other remedies for slow tools: caching repeated lookups, adding timeouts, and moving slow tools off the critical path where the task allows.